**I'm new to this plugin, and I've just been handed a bank's template with its own fonts and section names. My guess is that the pitch-deck skill is meant to keep all of that as it is. Have I got that right?**

Yes. In Anthropic's financial-services repository, the pitch-deck skill of the Pitch Agent plugin has a Content Mapping Reference, a guide to placing source data into a template, and it gives four rules for adapting to a specific template. Follow the template, using its section names if they differ. Match its style, which means its existing fonts, colors and bullet styles. Preserve its structure, and don't rearrange sections unless necessary. Respect its spacing, so that content fits the designated areas without overflow. Of the four, the structure rule carries an explicit exception: rearranging is allowed when it is necessary.